A travel planning chatbot answers the first question well, but the follow-up fails with a 400 validation error. To save database space, the developer had trimmed long, unreadable strings from the stored history.

Those strings were the `encrypted_content` values of results from the web search tool on the Claude Messages API. The API decrypts them in later requests to put the earlier search results back into Claude's context. A request in which `encrypted_content` is absent or altered is rejected with that 400.

The fix is to store the assistant's content blocks untouched and return them exactly as they arrived. With the Anthropic Python SDK:

```python
client = anthropic.Anthropic()
tools = [{"type": "web_search_20250305", "name": "web_search"}]
messages = [{"role": "user", "content": "What's on in Lisbon this week?"}]

first = client.messages.create(
    model="claude-opus-5-6", max_tokens=4096, messages=messages, tools=tools
)
messages.append({"role": "assistant", "content": first.content})
messages.append({"role": "user", "content": "Which events are outdoors?"})
second = client.messages.create(
    model="claude-opus-5-6", max_tokens=4096, messages=messages, tools=tools
)
```